Criterion direction, as described in the variant manifest contract of the claude-for-manufacturing plugin, states whether a lower or a higher value counts as better on a given criterion of an engineering trade study. It is set for each criterion individually because criteria differ: mass and cost are lower-is-better, while others are higher-is-better. The contract warns that "Getting this wrong silently inverts the result." The `trade-study-report` skill loads direction separately from the variant manifest.